Diego, who administers developer tooling for a games studio, wants to switch how centrally controlled settings reach his engineers and reorder the groups at the same time, without a moment when only half the change is in place.

The Claude beta API keeps both items in the Claude Code managed settings configuration: the organization's managed settings mode and its RBAC Group order.

```
GET  /v1/organizations/claude_code/managed_settings/configuration
POST /v1/organizations/claude_code/managed_settings/configuration
```

`GET` returns the current mode and group order. `POST` changes the mode, the order, or both, and does so in one atomic write. Diego reads the configuration first to see what is set, then sends both changes in a single `POST` so that they are written together.